**Q: What argument did Steve Corfield make for certifying people on Claude?**

A: Steve Corfield, head of global business development and partnerships, tied company performance to skilled people. In Anthropic's July 23, 2026 announcement expanding the Claude Certification Program, he said: "The companies that pull ahead over the next twelve months will be the ones with enough skilled people to put Claude to work on their hardest problems." He supported this with a historical argument: "Every major technology shift has been carried by a trained, trusted workforce, and AI is no different." He added that this was why the world's largest firms were certifying their people by the tens of thousands.